# Notifications and Message Patterns in the Model Context Protocol

In the 2026-07-28 revision of the Model Context Protocol (MCP), every message between a client and a server follows JSON-RPC 2.0. One message type, the notification, is one-way. A client can send one to a server, a server can send one to a client, and whichever side receives it MUST NOT send a response.

A notification has this structure:

```typescript
{
  jsonrpc: "2.0";
  method: string;
  params?: {
    [key: string]: unknown;
  };
}
```

The `method` string is required and `params` is optional. There is no `id` member, and a notification MUST NOT include one. A request, by contrast, must carry a string or integer ID that its response repeats.

MCP supports three message patterns that define how clients and servers interact:

1. **Request and Response.** The client sends a request, and the server answers with either a result or an error.
2. **Multi Round-Trip Requests (MRTR).** The server needs additional input from the client, such as elicitation, before it can complete the request.
3. **Subscribe and Notify.** The client subscribes to a stream of notifications from the server, which are sent as they occur.

The third pattern does not step outside the request model. A long-lived request such as `subscriptions/listen` is still request/response, and its response is simply an open stream of notifications. Any state belonging to that subscription is scoped to the `subscriptions/listen` request itself and not to the connection underneath it. A client reading the stream handles each notification as it arrives and sends no response to any of them.